Three capital letters decide whether Ruby finds the client class for Claude Platform on AWS, Anthropic's service for using Claude through AWS. The mixed-case spelling `AwsClient` ends in a `NameError`; the working name is `Anthropic::AWSClient`. If the environment already holds `AWS_REGION` and `ANTHROPIC_AWS_WORKSPACE_ID`, the constructor runs with no arguments. Otherwise it is given `aws_region:` and `workspace_id:`.

```bash
gem install anthropic aws-sdk-core
```

```ruby
client = Anthropic::AWSClient.new
```